**New to the Claude API here. What can make it return a 404?**

A 404 Not Found, with error type `not_found_error`, has four causes:

- The model ID contains a typo.
- The model ID belongs to a retired model.
- The model exists, but it is not available to your organization.
- The API endpoint you called is invalid.

Three of the four concern the `model` value, so compare it with the exact IDs in the models documentation, and call `GET /v1/models` to see what your organization can use. Check the endpoint path as well. Retrying an unchanged request is no fix, since a 404 is not retryable.